**Printing Anthropic PHP SDK spans to the console**

*Quickest way to see Claude API spans in my terminal? PHP, OpenTelemetry.*

Build a tracer provider whose span processor uses the console exporter. Three OpenTelemetry classes are involved: `ConsoleSpanExporterFactory` creates the exporter that prints spans, `SimpleSpanProcessor` wraps that exporter, and `TracerProvider` takes the processor in its constructor.

```php
use OpenTelemetry\SDK\Trace\SpanExporter\ConsoleSpanExporterFactory;
use OpenTelemetry\SDK\Trace\SpanProcessor\SimpleSpanProcessor;
use OpenTelemetry\SDK\Trace\TracerProvider;

$tracerProvider = new TracerProvider(
    new SimpleSpanProcessor((new ConsoleSpanExporterFactory())->create()),
);
```

Note the call to `create()`: the processor receives the exporter that the factory produces. This provider prints each span from the Anthropic PHP SDK to the console once it is in use. Register it before the first Claude API call you want traced, either globally through `Sdk::builder()` or by passing it to a client in the `openTelemetry` option.